**Our scanner outputs a JSON object with scores and rule names. Do I have to strip all that before answering an Inference hooks request?**

You can leave it in. Anthropic ignores unknown fields in the verdict body, so the AI security server of a Claude Enterprise organization may return a richer object as long as the required `action` field is there:

```json
{"action": "allow", "scanner_score": 0.02}
```

Here `scanner_score` is your own field and has no effect. Watch the size, though: Anthropic reads 64 KiB of the response body at most, and the body must be sent uncompressed. Answer directly from the configured URL, because redirects are not followed. Any cookies that your server sets are ignored.